**Finding the raw transactions behind a TRES Finance summary entry**

After many small sub-transactions have been collapsed into one aggregated entry, the individual records still exist. TRES Finance always keeps the original raw sub-transactions, because its rollups are non-destructive, a point stated in the tres-rollup-rules skill of its Claude Code plugin. The place to see those preserved originals is a report called **Rollup Breakdown**.